Priya had just moved from accounts payable into her company's controls team and was asked to sort a long list of controls into types. Most were easy to tie to one process, such as a supervisor approving journal entries. A few, like the board committee's oversight of the financials, touched everything at once, and she had no label for them.

The audit-support skill in Anthropic's finance plugin, in the knowledge-work-plugins repository, calls these entity-level controls. It defines them as broad controls that operate at the organizational level and affect multiple processes. They are one of its common SOX 404 control types, alongside IT general controls, manual controls, automated controls and IT-dependent manual controls. Priya could file any company-wide control that cut across several processes under that heading. The skill does not give audit or legal advice, so qualified financial professionals should review her classification.